With nothing to score answers against, there is no way to tell whether a faster version of a Claude application lost quality. Asking a developer how large a drop they would accept serves no purpose for a project lacking an eval, so latency optimization leaves that question out. Any timings from such a project are marked with the label "quality not checked".